Writing a structured log entry from a Python MCP tool takes one call on the context object `ctx`:

```python
await ctx.info("Processing", count=42)   # also: ctx.debug, ctx.warning, ctx.error
```

A TypeScript tool handler builds the notification itself, using `extra.sendNotification({ method: "notifications/message", params: { level, logger, data } })`. There the params hold the level, a logger name such as `"my-tool"` and the data to record. The server-capabilities reference of the `build-mcp-server` skill gives both forms under MCP logging, whose TypeScript method name is `notifications/message`.